**Q: The Claude Code Migration Kit's translation kickoff prompt has some bracketed bits. What am I supposed to put in them? Also, my queue emits modules, so does the prompt even fit?**

A: It fits. The prompt, `prompts/04-translation-kickoff.md`, says to swap the word "file" for whatever your queue emits, such as modules or units.

There are four placeholders. `[100]` is the batch size. `[TODO(port)]` stands for your greppable markers, the TODO/PERF/BUG markers defined per §3 of the migration's rulebook. `[implementer model]` and `[reviewer model]` name the models for the agents that translate and the agents that review. Those two values come from the Model plan that was signed off at the feasibility gate.